Recovery runs once per conversation in a publishing house's audiobook assistant: after the first failure, a flag marks the problem as solved. Chapter two's narration then finishes, and its delivery throws an unhandled 404.

The assistant pairs async tools with a Claude Messages API message thread (beta header `message-threads-2026-08-12`), a short-lived server-side copy of the conversation. When a continue request carrying a result returned `thread_not_found`, the code correctly replayed its own history, result included, with `"thread": {"type": "create"}`. The mistake was trusting the new thread more than the old one.

Two things can still go wrong. The new thread expires 5 minutes after its last request, like any other. And on some threads, every request that carries a later result returns `thread_not_found` again. Remove the flag and keep the replay path active for each result. If most late results end up replayed, send the conversation without `thread`.